**Q: New to Claude Code. My plan includes usage, so why am I seeing "You've hit your monthly spend limit"?**

On a plan with included usage, this message means two things happened: your request needed usage credits, and those credits have reached a spend limit. Usage credits are additional usage beyond what the plan includes.

A request needs usage credits in two situations:

- One of your plan's usage windows, such as the session window, has run out.
- Only usage credits pay for the request. A request to a model that bills to usage credits is one example.

The message looks like this:

```text
You've hit your monthly spend limit · raise it at https://claude.ai/settings/usage?from=cc_cli_limit_message
```

Run `/usage` to see your plan's windows and when each one resets.